**We close out each workflow in our own database when its "ended" event shows up. Does that still work if someone removes the Managed Agents session mid-run?**

It depends on how the session is removed. In Claude Managed Agents (beta), archiving or deleting a session with open workflow runs (executions of agent-written, multi-agent programs) might return 400, but either can succeed.

A successful archive ends each open run with `{"type": "stopped"}`. The run's `workflow_run.status_ended`, and the `workflow_run.phase_ended` of any phase that was still open, don't arrive on the event stream, so a stream listener misses them. List the session's events to read them.

After a successful delete, no `workflow_run` event reports the end of the session's runs. Your database needs another trigger for that case, such as the delete itself.